**Replacing a manual offboarding step with Python**

Staff at a subtitle translation service click through the Claude Console each time a studio closes its account. The developer wants a Python script to do it. Studios pay for Claude usage through Linked billing (Claude Platform OAuth, beta), so the script revokes the studio's connection, using the `connection_id` stored at linking time. `httpx2` comes with the Anthropic SDK. The client assertion is a JWT that authenticates the app, read from the file that `CLIENT_ASSERTION_FILE` names.

```python
import os
from pathlib import Path

import httpx2

assertion_file = Path(os.environ["CLIENT_ASSERTION_FILE"])

response = httpx2.post(
    "https://auth.claude.com/v1/oauth/revoke",
    json={
        "connection_id": "ocon_01HV9Z",
        "client_id": "clid_01ABcDeFgHiJkLmNoPqRsTuV",
        "client_assertion_type": "urn:ietf:params:oauth:client-assertion-type:jwt-bearer",
        "client_assertion": assertion_file.read_text().strip(),
    },
    timeout=10,
)
if not response.is_success:
    raise RuntimeError(f"Revoke failed: {response.status_code} {response.text}")

print(response.json()["revoked_connection_ids"])
```

The script tests `response.is_success` first, then prints `revoked_connection_ids`, the connections that the request ended. New requests that bill the studio stop until the service exchanges the code of a new approval.